**How to plan a promotion with two PaidSync skills**

PaidSync is a Claude marketplace plugin for working with your own ad accounts. Its skills are each intended for one type of request. Planning a promotion raises a money question and an ideas question, and the plugin has a skill for each.

**Step 1: Settle the budget.** A promo budget is one of the topics of `budget-pacing`. Use the same skill to ask whether you will overspend the monthly budget, how pacing looks, where to add or move budget and which channel is worth it. Whether to scale also belongs here, and so does a spend cap or alert.

**Step 2: Name your competitors.** The skill `competitor-ads-scan` works from named competitors, so decide which ones you want examined.

**Step 3: Ask what they are running.** With those names, `competitor-ads-scan` reads their ads in Meta's Ad Library and groups the themes. It is the skill for competitor ads, Ad Library research and new ad angles, so a request for fresh angles for the promotion fits it as well.

**Step 4: Turn to the other skills as questions come up.** Budget pacing and competitor ads are two of eleven skills in the plugin. The remaining nine are a start-here guide, search terms cleanup, Meta audit, creative fatigue, campaign check, tracking health, waste across channels, what needs attention and results recap.